**Version requirements for dynamic workflows in the Python Agent SDK**

Dynamic workflows, Claude Code's feature for orchestrating many subagents from a script, require Claude Code CLI v2.1.154 or later. The Python Claude Agent SDK bundles a compatible CLI in `claude-agent-sdk` 0.2.90 and up, so one install command is enough:

```bash
pip install -U "claude-agent-sdk>=0.2.90"
```

Notebook users should watch for one catch. If the kernel had already imported an older SDK version before the upgrade, it must be restarted so that Python picks up the new one.